Nobody on the operations team at a dental supply distributor can find a signup button. They want to run their reorder agent as a deployment that they operate themselves, on their own Kubernetes cluster with their own PostgreSQL database, and they have spent an afternoon hunting for a setting that unlocks it.

The offering that matches is self-hosted Claude Managed Agents, and access to it is granted on request. To ask for access, the organization contacts its Anthropic account team.

One check can save them the request. A developer who belongs to a Claude Console organization that already has access should sign in to the Claude Console at https://platform.claude.com and switch to that organization. If none of the team's organizations has access, the next step is a message to the Anthropic account team.